Once a request hook is written in Python, the Anthropic SDK client has to be told about it. That happens at construction: the functions are collected in a list and handed to `Anthropic()`. One hook gives a one-item list, and two hooks give a two-item list. The keyword argument that takes this list is `middleware`, named after the SDK feature that intercepts requests and responses.

```python
from anthropic import Anthropic


def first(request, call_next):
    return call_next(request)


def second(request, call_next):
    return call_next(request)


single = Anthropic(middleware=[first])
several = Anthropic(middleware=[first, second])
```